**Does `allowedProviders` only affect Claude Code in the terminal?**

*I'm about to set `allowedProviders` in `managed-settings.json` to lock Claude Code to our Claude apps gateway. That's a CLI-only thing, right? Claude Desktop won't notice?*

Claude Desktop is affected. Once `allowedProviders` is set in `managed-settings.json`, the Cowork and Code tab sessions in Claude Desktop must match the list too, so check how your Desktop users sign in first.

For Desktop signed in through the gateway, those sessions count as `"gateway"` when the user's gateway policy delivers settings under the `code` key. Other users need `"customEndpoint"` in the list, plus the gateway URL pinned as `ANTHROPIC_BASE_URL` in the file's `env` block. For Desktop signed in to claude.ai, Cowork needs `"anthropic"`, which also permits Claude Code sessions that connect directly to Anthropic.